**`bash -s` with the Claude Code install script**

`bash -s` is how a channel or version gets handed to the Claude Code native installer on macOS, Linux, and WSL. The value follows `-s` at the end of the piped command. Passing `stable` installs the stable version and makes that release channel the auto-update default:

```bash
curl -fsSL https://claude.ai/install.sh | bash -s stable
```

Passing a version number installs exactly that release:

```bash
curl -fsSL https://claude.ai/install.sh | bash -s 2.1.89
```